One of Nadia's Function results came back out of range, and her next appointment is weeks away. The paralegal is tempted to ask Claude what condition she has and what she should take for it.

Claude with the Function integration is not built for that. The integration, called the "Function Health" connector and available to Function members on Claude Pro, Max, or Ultra in the United States, lets her view lab results and ask health questions. Claude is designed to help users better understand and take ownership of their healthcare journey, not to provide medical advice, diagnoses, or treatment recommendations.

Nadia can use it to get oriented, for example by asking "Which health categories are most out of range in my labs?" and noting what she wants to discuss. For any medical decision, she should always consult her physician.